**Q: A colleague told me a kindergarten phonemic-awareness lesson from the `k12-lesson-plan-creation` skill might come with no student handout at all. That surprised me! Is she right?**

She is. According to the skill's ELA reference in anthropics/k12-teacher-skills, a K-2 phonemic-awareness or oral-language lesson often has no `student_materials` document, the one that carries the student pages. The cases it lists are RF.*.2 standards, RF.*.3 phonics warm-ups and listening comprehension. In these lessons students hold response cards or nothing.

The word used is "often", so this is not a rule for every such lesson. When the document is omitted, the skill tells Claude to say so in two places: the lesson plan's Materials line and its message to the teacher.